**Updating a vault credential: which fields accept changes**

A credential update in a Claude Managed Agents (beta) vault, the store of secrets for sessions, can change three things: the secret values, `display_name`, and `injection_location`. The last applies only to environment-variable credentials and controls whether the secret is substituted into request headers, request bodies or both. This update body enables body substitution:

```json
{"injection_location": {"body": true}}
```

Four keys stay fixed once the credential exists: `mcp_server_url`, `secret_name`, `token_endpoint` and `client_id`.